**Q: So I keep worrying that something I read about Zoom's Unreal wrapper is out of date or conflicts with something else. Has anybody collected the known trouble spots?**

The Zoom plugin for Claude, found under `partner-built/zoom-plugin` in Anthropic's `knowledge-work-plugins` GitHub repository, points to a file for this. Its Meeting SDK skill includes `references/unreal.md`, a pointer page for questions about the Unreal wrapper of the Zoom Meeting SDK, and that page directs readers to this file "for known contradictions and lag risks":

```
../unreal/references/versioning-and-compatibility.md
```

The path is relative to the `references` folder that holds `unreal.md`, so it leads into the Meeting SDK skill's `unreal` directory. The pointer page gives only the link and does not list the contradictions or lag risks itself.